Starting an interactive Claude Code session inside another one used to mean that the inner session went unsaved. The condition today is narrower: you can see the notice about an inherited `CLAUDE_CODE_CHILD_SESSION` marker when the session you started from has its own saving switched off. The earlier behavior, in which such nested interactive sessions weren't saved, belongs to versions before v2.1.337.